The services and reseller partner directory is Anthropic's listing of its network of services partners and resellers for Claude. These are the firms that help businesses buy, deploy and build with Claude. Anthropic presents the directory on its Claude partners page, claude.com/partners, and invites visitors to explore the network through it.